**Low-latency MCP events for local agents and open streams**

A local agent, a stdio server or an HTTP client able to keep a stream open can get events quickly without waiting for a polling interval. The trade-off is that every subscription ties up a connection on the server side, which rules out servers that scale to zero or that are limited in how many connections they hold. In the Model Context Protocol (MCP) Events extension proposal SEP-3415, dated 2026-10-05, this mode is called push, and its method is `events/stream`.